**When session size, not call volume, precedes a 429**

Fetching the transcript of a very large local session (one that ran on a user's machine) might end in a 429 even if your organization has sent few Claude Compliance API requests. Do not read every 429 from `GET /v1/compliance/apps/sessions/local/{session_id}/messages` as a sign of spent quota. One of them has nothing to do with rate limiting or with any cap on your organization, and it is known as "Server busy reading large transcripts".